`client.beta.memory_stores.memories.create` is the Python SDK call for putting a text document into a Claude Managed Agents memory store, a workspace-scoped collection of small text files that persists across sessions (public beta). Calling it before any session has run seeds the store with reference material. Seeding is optional. The store ID goes first as a positional argument, followed by `path` and `content` as keyword arguments.

```python
client.beta.memory_stores.memories.create(
    store.id,
    path="/formatting_standards.md",
    content="All reports use GAAP formatting. Dates are ISO-8601...",
)
```